**New to this. I installed Claude Desktop and want Claude to run my iPhone app in its simulator pane. Do I still need Xcode?**

Yes. The iOS Simulator pane in Claude Code Desktop (public beta, macOS) shows your app running in Apple's iOS Simulator, and it relies on Apple's simulator tooling, which the desktop app doesn't include. Xcode provides the simulator devices. Before you start a session, check that you have all three of these:

* Claude Desktop v1.24012.0 or later
* A Mac running macOS 15 or later
* Xcode with the iOS platform installed

Pay attention to the last item: the iOS platform has to be installed in Xcode as well.